# Design note: placeholders keyed on the control alone

The daily Security posture check for the Compliance API compares the endpoint's current results with Activity Feed attestation activities stored in a SIEM. Where one source lacks something, the job keeps a placeholder for it, stored separately from real activities. This note covers three decision-table rows whose placeholders use only the security control as their key.

| Row | Newest stored activity | Response |
| --- | --- | --- |
| 9 | `attested`, `changed`, or `renewed`, with `accepted_risk` | `attestation` is `null`; `status` is `passed`, `matches_profile`, or `exceeds_baseline` |
| 11 | None, or one whose value is not `control_failed` | `status` is `failed`; `current_value` is `null` |
| 15 | `attested`, `changed`, or `renewed`, with no earlier row fitting | `attestation` is `null` |

**Suppression.** As long as one of these placeholders is unresolved, the job raises no further flags for that control.

**Resolution.** Any one of three events closes the placeholder: a newer activity arrives, the attestation shows in the response, or two consecutive runs fit a different row.

**The row 11 clock.** Row 11 means the store is missing an attestation as Failed. Its 15-day wait for a late activity begins with the first run that shows the `status`, so the job has to record that run. Row 10, an attestation with no matching activity, starts its clock at `attested_at` instead, and the two rows should not share one start-time rule.

**The row 9 exit that needs review.** A row 9 placeholder may resolve because the attestation appears with `status` `failed_check_accepted_risk`. The accepted risk is then in effect, and the job flags it for review a single time.